A developer building an activity feed for a garden-design assistant stores every incoming event in a table with a required timestamp column. Most rows insert cleanly, but some items from the live connection have no timestamp field at all and crash the insert.

Claude Managed Agents has two kinds of events here. All persisted session events carry three fields: `id`, `type` and `processed_at`. The last is an ISO 8601 timestamp set when the event finishes processing.

The items that lack it are `event_start` and `event_delta`, preview events that exist only on the stream. They carry only the `id` of the event that they preview, so he should keep them out of the table and use that `id` to relate them to the persisted event. The column should also allow nulls, because events he sends can show `processed_at` as `null` while queued.